**Reading the plan type from a trace**

An integration engineer writes a parser that sorts Claude for Word traces by the plan of the user's organization. It handles values beginning with `claude_` and then rejects a record that reads `external_gateway`.

The attribute is `org.type` on `agent.query`, the root span that Claude for M365 sends to a custom OpenTelemetry collector for each user turn. It gives the plan type of the user's Claude organization, such as `claude_team` or `claude_enterprise`. With a Claude for Government sign-in it has the fixed value `external_gateway`, so the parser should accept that value.

The parser also has to allow for a missing attribute. `org.type` is sent only with a Claude account or Claude for Government sign-in, and members who sign in through the Enterprise Admin Console do not get it.